A developer writing a recipe-scaling helper has functions that naturally produce numbers and dictionaries: a total gram count, or a record with several fields. He is unsure how to hand those values back to Claude.

With the tool runner, the beta Claude SDK helper that executes tools for Claude, structured data such as a JSON object or a number gets encoded as a string before it is returned. That string then becomes a single text content block.

In Python, the return lines inside a tool look like this:

```python
return json.dumps({"total_grams": 750, "servings": 6})
```

```python
return str(a + b)
```

The TypeScript equivalents, inside a tool's `run` function, are:

```typescript
return JSON.stringify({ total_grams: 750, servings: 6 });
```

```typescript
return String(input.a + input.b);
```

His recipe tools keep computing real numbers and objects internally, and they convert only at the final return statement.